The Authentication section holds the settings used to configure single sign-on (SSO) for Claude. Two things are set there: the primary SSO connection, and the policies that apply across multiple joined Claude or Claude Console organizations. Joined organizations are those linked to the same parent organization, the entity that stores SSO settings so they can be shared.